**Decision guide: which Anthropic Console prompt feature fits the problem?**

This guide covers features that Anthropic announced for its Console on October 14, 2024.

**Your prompts were written for another provider's model.** Use the prompt improver, which has Claude refine existing prompts. Anthropic's reasoning is that prompt quality strongly affects how successful responses are, while best practices are slow to implement and often vary across model providers. Kapa.ai, a company that turns a technical knowledge base into a production-ready AI assistant, used the improver to move multiple critical AI workflows to Claude. Its co-founder Finn Bauer said: "Anthropic's prompt improver streamlined our migration to Claude 3.5 Sonnet and enabled us to get to production faster."

**Outputs drift from the format you want.** Add examples. Anthropic ranks this among the most effective ways to improve response quality, especially for getting a specific output format followed precisely. It lists three benefits: higher accuracy through less misinterpretation of instructions, greater consistency in formatting, and stronger performance on complex tasks.

**You have examples that need adjusting.** Use example management in the Workbench, where multi-shot examples (several samples supplied with one prompt) are kept in a structured format. There you can edit existing examples or add new ones as clear input/output pairs.

**You have no examples at all.** Use Claude-driven example generation. Claude automatically writes synthetic example inputs and draft outputs for the prompt.